A marketing coordinator has a polished summary that includes figures drawn from an outside data provider, and he would like to forward it straight to the firm's mailing list. Two statements in the Claude for Financial Advisors disclosure bear on his plan. First, outputs of the plugin are not intended for direct distribution to clients, investors or the public without any review and approval required by the user's firm, so whatever sign-off his firm requires comes before sending. Second, content obtained from third-party providers remains subject to applicable third-party terms and restrictions. The plugin draws its data from outside systems through connectors, and the provider's terms still apply to the figures in his summary.